Four values let Anthropic renew a Notion MCP token in Claude Managed Agents (beta): the refresh token, your OAuth client ID, the token endpoint URL and the way the client authenticates there. They are grouped under `refresh` in an `mcp_oauth` credential kept in a vault, Anthropic's managed credential store:

```json
"refresh": {
  "refresh_token": "<refresh token>",
  "client_id": "<your OAuth client_id>",
  "token_endpoint": "https://api.notion.com/v1/oauth/token",
  "token_endpoint_auth": { "type": "none" }
}
```

Nest this object within the credential's `auth` object, at the same level as `"type": "mcp_oauth"`, `mcp_server_url`, `access_token` and `expires_at`.